**Path rules checked on every plugin or version upload**

Path rules in the Claude Enterprise Plugins API restrict where files sit and how they are named:

- Nothing may be under a top-level `bin/` directory. Executables go in a different directory.
- Each path is relative and has no `..`.
- The permitted characters are letters, digits, spaces and `_ . - / ( ) ,`.
- Two paths cannot differ only in letter case, Unicode normalization, or trailing dots and spaces, so `Read.md` and `read.md` cannot be uploaded together.